**How access by Anthropic employees appears in the Compliance API**

Access to customer data by an Anthropic employee, made under a permitted access reason, has its own activity type in the Claude API's Compliance API feed. These entries are listed alongside the tenant's other compliance activities by `GET /v1/compliance/activities`, and they can be selected with that endpoint's `activity_types[]` filter. The type to look for is `anthropic_access`.